Routing tickets, chatting with customers who need support, moderating content, summarizing legal documents, and running shopping or merchant agents are five jobs that developers commonly give to Claude. For each of these jobs, Anthropic has written a detailed guide aimed at production use. Together they make up the Claude Platform's guides to common use cases, found at https://platform.claude.com/docs/en/about-claude/use-case-guides/overview.